# How to move the repository reviewer from the notebook to a schedule

The Claude Cookbook's scheduled repository reviewer runs its first two review cycles by hand in a notebook, using the Claude Agent SDK for Python. On a schedule, one cycle equals one invocation of the companion script `scheduled_review.py`.

1. **Read the script once before scheduling it.** It carries the same schemas and reply readers as the notebook, runs from its own service directory, and takes the repository to review as its argument.

2. **Choose a persistent host.** Resuming a session requires two local files to last from one cycle to the next. One is `.last_review_session`, kept beside the script. The other is the SDK's session transcript, written under `~/.claude/projects/`, or under `projects/` in `CLAUDE_CONFIG_DIR` when that variable is set.

3. **Pick the job's user.** Limit its file access to what the review needs, and perform every setup step as that user.

4. **Create the service directory outside the reviewed repository.** Use Python 3.11 or later:

   ```bash
   sudo mkdir -p /srv/reviewer && sudo chown $USER /srv/reviewer && cd /srv/reviewer
   python3 -m venv .venv
   .venv/bin/pip install "claude-agent-sdk>=0.2.140"
   cp /path/to/scheduled_review.py .
   ```

5. **Expect a cold first review.** With no `.last_review_session` in the service directory, the script reviews without resuming. Once the file exists, it resumes the previous Agent SDK session. The persistence that notebook variables stood in for lives in the script's `read_state` function.

6. **Search logs for the script's markers.** The script writes `REVIEW-RUN` in the places where the notebook writes `REVIEW-CYCLE`. A search for `REVIEW-CYCLE` in a scheduled log never matches, because the notebook's markers do not appear there.